**In what order do Claude streaming events arrive?**

*The first event in my stream has a Message in it, but `content` is empty. Is that a bug? And how do I know when things are finished?*

An empty `content` is expected there. A Claude Messages API stream follows this flow:

1. `message_start` holds a `Message` object with empty `content`.
2. A series of content blocks follows and supplies the actual content.
3. One or more `message_delta` events report top-level changes to the final `Message` object.
4. A final `message_stop` event closes the sequence.

Treat `message_stop` as the end, since `message_delta` can occur more than once. Streams might also include any number of `ping` events, and new event types may be added, so handle unknown types gracefully.